The points of failure for a Claude Enterprise MCP tunnel request are checked in a fixed order. First comes the tunnel client's connection to Anthropic. Second is the TLS handshake between Anthropic and the proxy. Third is the proxy's routing to your MCP server. If the tunnel client and proxy logs show nothing for the request, do the organization, certificate, and route checks.